Subagents in Claude Code are isolated assistants for side tasks. A subagent's name, description and tool list load at session start, while its body loads only when it is called via the Agent tool. It then runs in its own isolated context window, and only its final message (a summary plus metadata) returns to the main session. Anthropic recommends subagents for parallel work and for isolated side tasks such as deep search, log analysis or a dependency audit.